**Q: We're moving from Zoom webhooks to WebSockets. I believe the event JSON is the same either way. True?**

True. The WebSockets skill in the Zoom plugin for Claude states that events received via WebSocket have the same format as webhook events. The top level has `event` (the name), `event_ts` (a timestamp) and `payload`, which holds `account_id` and an `object`. In the skill's sample `meeting.started` event, `object` contains `id`, `uuid`, `host_id`, `topic`, `type`, `start_time` and `timezone`:

```json
{
  "event": "meeting.started",
  "event_ts": 1706123456789,
  "payload": {
    "account_id": "abcD3ojkdbjfg",
    "object": {
      "id": 1234567890,
      "uuid": "abcdefgh-1234-5678-abcd-1234567890ab",
      "host_id": "xyz789",
      "topic": "Team Standup",
      "type": 2,
      "start_time": "2024-01-25T10:00:00Z",
      "timezone": "America/Los_Angeles"
    }
  }
}
```